**Q: I saw a "HIPAA configuration" mentioned for Claude Code. Who is it for, does Claude Code behave the same under it, and does it work with a gateway?**

The HIPAA configuration applies to Claude for Enterprise organizations that have HIPAA enabled. Claude Code doesn't behave identically under it: some features are turned off, and others are off by default. The gateway question matters, because sessions that go through a gateway aren't eligible for the HIPAA configuration. A gateway is a layer placed between developers and the API provider, such as a self-hosted Claude apps gateway or another LLM gateway. Check how your developers sign in and connect, since eligibility depends on the sign-in and connection method they use.